**Q: When the Zoom web SDK reports 4000, I should tear everything down and make the user rejoin right away, yes?**

No. Code `4000` is RE_CONNECTING, meaning the SDK is reconnecting to the meeting, and the advice is to wait for reconnection. Rejoining is the advice for `4001` DISCONNECT, where you check the network and then try to rejoin. Both come from the Zoom Meeting SDK for Web error-code reference in the Zoom plugin, a Claude plugin in Anthropic's knowledge-work-plugins repository.

Other connection errors there include `4003` INVALID_PARAMETER, an invalid join parameter that calls for checking all required fields. Code `4008` PARTICIPANT_EXIST means the user is already a participant, and `4009` SERVER_ERROR is an internal server error for which you retry the request.